**Held tasks and retained data after cancelling Claude**

Scheduled tasks going on hold and data being retained for a possible return are two effects that the end of a paid Claude plan has on Claude Duet. Access to Claude Duet itself also stops at that point. Retention helps people who resubscribe, since their data is still waiting. Those who prefer that Anthropic not hold on to it have to delete it while the paid plan is still active.